**Google's consent screen has a box about seeing, creating, editing and deleting resources. I only want to look around the Claude Console, so can I leave it unchecked? (Claude Models on Google Cloud, Anthropic managed.)**

Not if you want to get in. When Google shows the checkbox **See, create, edit, and delete your Anthropic-managed Claude Platform resources** and you leave it unselected, the Claude Console can't connect and asks you to try again. On the consent screen for Claude Models on Google Cloud (Anthropic managed), select the Google account you use in the Google Cloud console, select the checkbox if it appears, and click **Continue**. This screen concerns only the Claude Console, not the API and SDK calls your own code makes.